In a Model Context Protocol (MCP) SDK repository, a report that something isn't working gets the label `bug`, a request for a new feature gets `enhancement`, and an issue where further information is requested gets `question`. Only one of the three is chosen for an issue. They are the type labels of the MCP SDK tier system, and repositories that rely on GitHub's native issue types meet the rule without them.